A brewery's supply-ordering agent needs its sandboxes on the newer API tonight, and the on-call developer's draft script contains a lone Helm command. For self-hosted Claude Managed Agents on Google Kubernetes Engine (GKE), switching an environment to the Agent Sandbox add-on's `v1beta1` API takes three commands, run once GKE serves both APIs and the values file is edited.

From the top directory of the server's release archive, they delete the warm pools, upgrade the sandbox chart, and restart the dispatcher (which gives each session its sandbox pod) along with any egress gateway:

```bash
kubectl -n cma delete sandboxwarmpools --all
helm upgrade cma kubernetes/chart --namespace cma -f cma-values.yaml --wait
kubectl -n cma rollout restart deployment
```

The namespace, Helm release, values files and `--set` options must be the environment's own. The migration continues only after the upgrade succeeds. When its only failure is a conflict on `.spec.replicas`, the developer repeats the step with `--force-conflicts` added to `helm upgrade`.